**How does the key get onto the request when Claude calls our API from Slack? Does Claude write the auth header itself?**

Claude Tag adds the authentication, not Claude. Take a Claude Tag Bundle that is attached to your support channel and holds a credential, meaning a stored secret, for `billing.example.com`. Claude runs a command such as `curl` that calls this host over HTTPS. Claude Tag permits the request and attaches one of two things: the secret itself, or an access token that Claude Tag obtains by using the secret.

Your systems can set up such a credential with the Claude Tag API, which is in beta and available only to Claude Enterprise organizations.